Hedged requests and concurrent subagents are both classed as paid latency levers in a Claude API application. Either may be considered as a way to shorten the wait, and either adds to what a task costs. Before one is measured, the developer sees today's cost per task next to what the lever would add. A limit of no extra cost applies to the total per task, so such a lever may still be tried when paired with savings, for example a smaller model or fewer output tokens.